**SEP-3392 and extension repository names**

SEP-3392, the Model Context Protocol (MCP) Extension Lifecycle proposal created 2026-09-25, renames no extension repository. Repository URLs, package names and module paths therefore do not change. Existing Experimental repositories, such as `experimental-ext-interceptors` and `experimental-ext-tool-annotations`, are left unchanged. The proposal shows an extension's stage through the directory that holds its specification, for example `specification/beta/`. Paths inside a repository can still move, and links to an old specification path on the default branch break when that happens.